**New to this: how can I tell when a spend limit increase request in the Claude API was made, when it was settled, and how?**

Three fields of the `SpendLimitIncreaseRequest` object cover that. This is the object that the Claude API returns from calls such as Deny Spend Limit Increase Request.

- `created_at` is a date-time string, such as `"2019-12-27T18:11:19.117Z"`.
- `resolved_at` is a date-time string or `null`.
- `resolution` describes how the request was resolved. It is `null` while the request is pending.

A filled-in `resolution` is an object, for example `{"type": "decision"}`. Your code can treat `created_at` as a string every time, but it needs a `null` check for both `resolved_at` and `resolution` before using them.